**Could a dynamic workflow script read our server's environment variables or credentials? Self-hosted Claude Managed Agents.**

An interpreter stands in the way. With dynamic workflows (beta), the script that an agent writes to start and coordinate many agents executes inside your server's own process, and no other agent-written code runs there. The interpreter keeps the script from reaching environment variables and credentials, along with files, the network, other programs and other sessions.

The caveat is that the interpreter has no sandbox around it. Dynamic workflows are on by default, so if your organization doesn't allow agent-written code outside a sandbox, turn them off. These limits describe the script only: an agent that the script defines has the tools, credentials and permission policies of the session's agent.